The content-strategy skill is part of Anthropic's Small Business plugin, published in the GitHub repository anthropics/knowledge-work-plugins. It analyzes a business's sales data to find top performers and slow movers, layers in seasonality, and produces a prioritized 30-day content brief. That brief tells the owner what to push, what offers to run and what to hold. The skill's output is strategic only: it does no calendar scheduling and creates no creative assets.